**Q: Claude built a great flowchart in our chat and I want it for a presentation, and maybe to keep working on later. How do I get it out?**

Custom visuals, Claude's beta inline diagrams and charts on web and desktop, aren't saved automatically, but you have three ways to keep one:

- **Copy as image** grabs a static snapshot for notes, slides or a quick paste.
- **Download** saves the visual as an .svg or .html file.
- **Save as artifact** converts it into an artifact, which is persistent and which you can keep, publish and iterate on over time.

For your slides, Copy as image fits. To continue developing the flowchart, choose Save as artifact.